List Effective Spend Limits (`GET /v1/organizations/spend_limits/effective`) is a Claude API endpoint for Claude Enterprise organizations, not Claude Console organizations, that returns each member's effective spend limit and period-to-date spend. It can fail in two ways. It has its own error code, `organization_type_not_supported` (HTTP 400), and it can also return the general HTTP errors that any Claude API method may return.